**Code review: returning a custom tool result in Managed Agents (Ruby SDK)**

A pull request handles an `agent.custom_tool_use` event in a Claude Managed Agents session. A custom tool is one that the application runs itself before reporting the result. `run_tests` is the author's own helper.

```ruby
output = run_tests
client.beta.sessions.events.send_(
  session.id,
  events: [{
    type: "user.custom_tool_result",
    custom_tool_use_id: event.id,
    content: [{type: "text", text: output}]
  }]
)
```

**Comment 1: the payload is right.** The type is `user.custom_tool_result`, and `custom_tool_use_id` carries the id of the `agent.custom_tool_use` event, a value such as `"sevt_abc123"`. The result travels in `content` as a text block, for instance `{type: "text", text: "All 42 tests passed."}`. The method name `send_` has the underscore that the Ruby SDK requires.

**Comment 2 (blocking): the permission is never read.** `run_tests` executes unconditionally. Please inspect the event's `evaluated_permission` before anything runs. An `ask` has to be confirmed ahead of running the tool. For a `deny`, the code must neither run the tool nor send an answer.

**Comment 3: the decision logic is ours to write.** Whether a paused call is allowed comes from application code, such as an `approve(event)` function that consults a person or applies a rule. This job runs overnight with nobody watching, so paused calls should be answered `"deny"`. Answering `"allow"` to every paused call is never acceptable.

**Comment 4: check the branch that leads here.** The surrounding loop is outside this diff. Event types are Symbols in Ruby, so the `case event.type` branch should read `in :"agent.custom_tool_use"`, with an `else` that ignores the types we do not handle.